A roster and a dynamic workflow fit different shapes of work in Claude Managed Agents (beta). The roster (`subagents.predefined_agents`) is a list of agents that receive well-scoped tasks: cheaper workers, or specialists that bring their own system prompts and tools. A dynamic workflow (`"workflows": {"type": "enabled"}`) is a program that runs many agents in phases, and it suits a job with many pieces, work that can proceed in parallel, or a long task that should finish sooner. One agent can have both. These are members of the `multiagent_20261001` type, which Amazon Bedrock does not accept.